**I heard the canvas-design skill aims for art that resembles a scientific diagram. Is that really in the instructions?**

It is. Anthropic's canvas-design skill tells Claude to treat the abstract philosophical design "as if it were a scientific bible" and to borrow the visual language of systematic observation. In practice that means a dense accumulation of marks, repeated elements or layered patterns, which build meaning through patient repetition and reward sustained viewing. Claude is also asked to add sparse, clinical typography and systematic reference markers. The intended effect is a piece that could pass as a diagram from an imaginary discipline.